Which endpoints manage session threads in Claude Managed Agents on Amazon Bedrock?

Three endpoints in the beta API list, retrieve and archive threads, all nested under the session:

```
GET  /anthropic/v1/sessions/{session_id}/threads
GET  /anthropic/v1/sessions/{session_id}/threads/{thread_id}
POST /anthropic/v1/sessions/{session_id}/threads/{thread_id}/archive
```

List Session Threads is the first and needs only the `session_id`. Get Session Thread is the second and retrieves one thread, identified by `thread_id`. Archive Session Thread is the third, and it is a POST to the thread's path with `/archive` at the end. In a multiagent session, a coordinator may spawn the agents on its roster as session threads.